Guessing at seat availability is the one thing a community theater's box-office assistant should never do. Its developer therefore configured each request so that Claude has no choice but to call the seating-chart function. With an earlier model chosen, the assistant worked. After a change to Claude Sonnet 5.6, some requests return a 400 error.

Requiring a tool call in the request is known as forced tool use. On Claude Sonnet 5.6 (`claude-sonnet-5-6`), it is a setting that can make the request come back with a 400, and it is named together with prefill and sampling parameters as a trigger. Agentic tool use remains a typical use of this model; the risk lies in the forcing setting. The developer should look up forced tool use under "Request requirements" in the model's migration guide, https://platform.claude.com/docs/en/models/sonnet-5-6/migration-guide#request-requirements, and revise the request to match.